A raw SPIFFE token is unreadable until its payload is decoded, and comparing it with an Anthropic federation rule for the Claude API requires readable claims. Four steps get there: cut the JWT-SVID at its dots and keep the second piece, replace `-` with `+` and `_` with `/`, base64-decode, and parse the JSON. A single `jq` program performs all four, shown last in this pipeline:

```bash
spire-agent api fetch jwt \
  -audience https://api.anthropic.com \
  -socketPath /run/spire/sockets/agent.sock \
  -output json \
 | jq -r '.[0].svids[0].svid' \
 | jq -rR 'split(".")[1] | gsub("-";"+") | gsub("_";"/") | @base64d | fromjson'
```